To retry or not to retry is the question in a design review for an event-catering platform's workspace manager. The draft has a single branch labeled "didn't fully finish," and that branch resends the call.

Admin API workspace requests for Enterprise Frontier Safeguards (beta) need two branches, because the right actions are opposites.

When a response says that some changes might have been saved and others not, read the message. If it asks for `safeguards_storage` to be set to `none` first, do so. Then resend the same request. Anything already saved isn't repeated.

When a create request returns `workspace_created_incomplete`, never resend it. The workspace exists already, so another create would produce a second one. Follow the response's message, which usually says to update the workspace named in `error.details.workspace_id`. An organization with Legacy Zero Data Retention (ZDR) that is told to update should archive that workspace and create a new one.